The noise bar, derived from repeated baseline runs, marks which eval results are too close to the quality floor to act on in the model × effort cost walk for a Claude app. It applies on both sides. A cell (one model tier at one effort level) that passes inside the noise bar gets a second run, n >= 2, before it becomes the incumbent and the incumbent cost c* moves. A cell that fails inside the noise bar is re-tested before the walk steps right to higher effort on its account.